**How to create a CMEK key for Claude Platform on AWS with the AWS CLI**

This procedure creates the AWS KMS key used as a customer-managed encryption key (CMEK) for a workspace on Claude Platform on AWS. It assumes you have already written a key policy that gives the service principal `aws-external-anthropic.amazonaws.com` access to the key.

1. Work in the AWS account that hosts your organization, and note the workspace's region. The key must be created in that account and that region.
2. Save the policy as `key-policy.json`.
3. Run the command, with the key's region in place of `<REGION>`:

```bash
aws kms create-key \
  --region <REGION> \
  --description "Anthropic CMEK" \
  --key-usage ENCRYPT_DECRYPT \
  --policy file://key-policy.json
```

4. Find `KeyMetadata.Arn` in the output and copy it. The person who adds the key in Claude needs this ARN.

The remaining work happens on the Claude side. Sign in to the Claude Console through AWS and open **Encryption keys** on the Data retention page. If that section is missing, choose **Organization** in the dropdown menu at the top. Click **Add key**, type a **Display name**, and pick the key in **KMS key ARN**. When the key isn't listed, click **Enter ARN manually** and paste the value you copied. Finish with **Add**.

Teams that want to script the Claude side as well can skip the Console and call the endpoints listed in the IAM actions documentation.